Curious how the agent divided a large job among its agents in Claude Managed Agents (beta)? The plan is in the workflow, the program the agent wrote, and the agent can show it to you. Hold off until the workflow run is over and the session's status is `idle`. Your wording should ask for the workflow word for word in one code block and tell the agent "Do not start another run." Deliver that request as a `user.message` event.